# Five entry types compared: the finance plugin's journal-entry skill

The journal-entry skill in Anthropic's finance plugin (GitHub repository anthropics/knowledge-work-plugins) defines five entry types. They differ in what Claude is told to calculate and in which accounts carry the debit and the credit.

| Type | What is calculated | Debit | Credit |
|---|---|---|---|
| `ap-accrual` | Goods or services received but not invoiced by period end, from purchase order (PO) receipts, contracts or estimates | Expense accounts, or asset accounts for capitalizable items | Accrued liabilities |
| `fixed-assets` | Period depreciation by asset class and method, from the fixed asset register or depreciation schedule | Depreciation expense, by department or cost center | Accumulated depreciation |
| `prepaid` | Period amortization for each prepaid item, from the prepaid amortization schedule | Expense accounts by type (insurance, software, rent and so on) | Prepaid expense accounts |
| `payroll` | Accrued salaries, benefits, employer payroll taxes and, if applicable, bonuses | Salary, benefits and payroll tax expense | Accrued payroll, accrued benefits, accrued payroll taxes |
| `revenue` | Revenue to recognize based on delivery or performance | Deferred revenue, or accounts receivable | Revenue accounts by stream or category |

Several details sit behind these rows. The `fixed-assets` type covers intangibles as well as fixed assets, and the methods it names are straight-line, declining balance and units of production. Payroll salaries are accrued for days worked but not yet paid, benefits include health, retirement contributions and paid time off (PTO), and bonus accruals depend on plan terms. Revenue work begins with a review of contracts and performance obligations and includes adjusting deferred revenue balances.

Four of the five types debit an expense account in the ordinary case; `revenue` is the one that does not. The skill says qualified financial professionals should review every entry before posting.